# Design note: grouping content errors in a Claude API token counter

**Context.** Our service checks each request with the Claude API's `POST /v1/messages/count_tokens` endpoint, which counts a Message's tokens, including tools, images and documents, without creating the Message.

**Decision 1: send the whole request in one call.** The body accepts `messages` and `model` together with `system`, `thinking` and `tools`. We pass `system` as an array of text blocks, such as `[{"type": "text", "text": "Today's date is 2024-06-01."}]`, set `thinking` to `{"type": "adaptive"}`, use the model `claude-opus-5-5`, and give every tool a `name` and an `input_schema`. No second call is needed for tools or the system prompt.

**Decision 2: sort failures by the part of the request that the code names.** The endpoint reports its codes in `error.details.error_code`. A Python table maps each one to a group and its HTTP status:

```python
GROUPS = {
    "available_tools_limit_exceeded": ("tools", 400),
    "tool_name_conflict": ("tools", 400),
    "tool_reference_unresolved": ("tools", 400),
    "document_text_limit_exceeded": ("media", 400),
    "media_processing_failed": ("media", 400),
    "request_body_encoding_invalid": ("body", 400),
    "request_body_encoding_unsupported": ("body", 400),
    "request_json_values_limit_exceeded": ("body", 400),
    "request_body_too_large_after_decoding": ("body", 413),
}
```

**Reasoning.** All three tool codes and both document and media codes come with status 400, as do three of the four request-body codes. The status alone therefore cannot say which group failed. Only `request_body_too_large_after_decoding` stands out in this table, with 413.

**Scope.** The table covers content-related codes only. The endpoint has further codes, so the lookup needs a fallback for values that are not in `GROUPS`.